# How to bring your personal Claude work into a Team or Enterprise organization

A voluntary migration is a move you start yourself, from a personal Claude account into an organization account on the same email address.

1. **Open Claude on the web or in Claude Desktop.** The mobile apps can't start a migration.
2. **Switch to the organization account.** Click your initials or name in the lower left corner and select the organization. Owners of a Team organization have to do this too, because the option never appears in the personal account.
3. **Find the entry point.** A Team plan prompts you to choose when you accept the invite, and shows a reminder banner for about seven days if you don't pick right away. An Enterprise plan shows no prompt when you join. On either plan you can go to Settings > Account > Close your personal account. The name sounds final, but moves start there and nothing closes until you confirm.
4. **Choose "Bring what you can."** This is one of the two migration options under "Use your organization only," and it sends eligible content into the organization's workspace.
5. **Save anything that won't move, then click "Move now."** From that click the move can't be reversed. Your personal account closes and will be deleted, along with anything left in it, per Anthropic's data retention practices.

If the move fails, try it again, and contact Support after a second failure. Avoid the other option, "Start fresh," while you wait: anything that hasn't moved yet wouldn't move at all.